To have Claude's beta tool runner shorten its history right before the upcoming turn, check two prerequisites: the beta header for on-demand compaction is in place, and `context_management` has no `compact_20260112` entry, since that entry prevents compacting on demand. Then call the runner's helper, named per SDK:

- C# and Go: `CompactBeforeNextTurn()`
- Java, PHP and TypeScript: `compactBeforeNextTurn()`
- Ruby: `compact_before_next_turn`
- Python: `compact_before_next_turn()`